august's connector for Claude includes the question and conversation tools `ask_question`, `get_interview_transcript` and `list_conversations`. It also has two tools related to Figma, named `ask_question_about_figma` and `get_figma_connection`. The connector lets users interview digital twins one-on-one, where a digital twin is august's model of a real user trained on the company's own data.